# Glossary: idle time and volume retention in self-hosted Claude Managed Agents

**Pause.** A state in which an agent's running sessions are interrupted and new work is refused. The agent's `status.type` moves through `pausing` to `paused`, and an unpause returns it to `active`.

**Idle time.** How long a session has been idle. This clock can keep running while the agent is paused, so a long pause can carry a session past its limit.

**Idle limit.** The point after which a session's `/workspace` volume can be deleted. Each deployment type has its own setting, described in the next two entries.

**`CMA_SANDBOX_WORKSPACE_KEEP`.** The Docker Compose setting for the idle limit, placed in the `.env` file. Left at its default, the limit is 7 days.

**`dispatcher.retentionDays`.** The Kubernetes setting. Its day count goes back to zero after a pause on one condition: the dispatcher must have recorded that pause. The dispatcher looks every 5 minutes, and it makes the record only while the value is greater than `0`.

**Idle check (Docker Compose).** A check that happens once an hour or when the stack restarts. The first one after an unpause can remove any volume whose idle time exceeds the limit.

**Idle-time reset.** An update session request that carries no changes, sent by an administrator to each session that is idle or `paused`. When the agent is paused, the requests go out after its status reaches `paused` and immediately before the unpause.